**Capabilities > Allowed egress hosts**

**Capabilities > Allowed egress hosts** is the place in Claude Desktop's in-app configuration window where a user adds the hosts that shell commands need. It is the fix for this case: a profile or policy has left the local configuration in place, the setting is at **Not set**, and shell commands in Code sessions therefore reach no host. The window opens through **Help → Troubleshooting → Enable Developer Mode**, then **Developer → Configure Third-Party Inference…**.